**Am I right that my Cowork skills and connectors already work in the Claude in Chrome side panel, with no reinstalling?**

Yes. The side panel of the Claude in Chrome extension runs a full Claude Cowork session. Because of that, the skills, plugins and connectors you have already built are present when you open it, and there is nothing to set up in the browser. If you spent time assembling a Cowork setup elsewhere, you don't rebuild or reconfigure it for Chrome; the same setup is available beside the page you are working on.